**Decision guide: EOR or entity in the international-expansion skill**

Step 2 of the international-expansion skill (employment-legal plugin, Anthropic's claude-for-legal repository) addresses whether to hire abroad through an EOR, an employer of record, or through the company's own legal entity. Its instruction to Claude is "Do not make this decision." Claude is to produce a structured framing document precise enough for the CFO and tax counsel to decide.

The skill's six factors:

| Factor | Points toward EOR | Points toward entity |
|---|---|---|
| Headcount in 12 months | Fewer hires | More hires |
| Timeline to first hire | Short runway | Longer runway available |
| Strategic commitment | Testing the market | Long-term presence |
| Cost sensitivity | EOR markup acceptable | Scale makes entity more efficient |
| Control needs | Low; EOR employer handles local HR | High; direct employer relationship wanted |
| IP sensitivity | Lower | Higher; entity ownership cleaner |

The table gives directions without numbers. Headcount break-even points, EOR markup ranges, setup costs and timelines vary by country and provider, so Claude is told not to hardcode them and to route them to tax/finance and the EOR provider.

Four drafted questions go to the CFO and tax counsel:

1. At what headcount does entity setup become more cost-effective than an EOR, counting EOR markup, setup costs and ongoing compliance burden?
2. Only where roles carry permanent establishment (PE) risk: do they create a taxable permanent establishment in the country, and if so, does the entity timeline change?
3. If the company starts with an EOR and converts later, what transition risks face employees already on the EOR?
4. Who is the preferred EOR provider for the country, and has its local compliance track record been vetted?